**Q: Where does the text being classified actually go? Is there a special input parameter for it when using structured outputs?**

It travels in an ordinary user message. Structured outputs on the Claude API split the work in two: the message carries the content and the instruction, and the schema in `output_format` defines the shape of the answer. In the Python SDK:

```python
from pydantic import BaseModel

client = Anthropic()


class Classification(BaseModel):
    category: str
    confidence: float
    tags: list[str]
    sentiment: str


feedback_text = "Great product, but the delivery was slow."
response = client.messages.parse(
    model="claude-opus-5-6",
    max_tokens=1024,
    output_format=Classification,
    messages=[{"role": "user", "content": f"Classify this feedback: {feedback_text}"}],
)
```

The prompt here says only "Classify this feedback:" followed by the comment. The field names and types come from `Classification`.